**Working with Claude on a task that spans several repositories**

When a development task touches code in two or more repositories, Claude can see them together, since one chat or one project may hold several. The condition is size, because everything added must fit inside Claude's context window. The feature that makes this possible is the GitHub integration.